`predefined_agents` is a list found under both `subagents` and `workflows` in the `multiagent` configuration of an agent in Claude Managed Agents (beta). The `multiagent` field lets an agent hand work to other agents. A consistency rule covers these lists: the agent itself and every agent they name must pin the same `inference_geo`, the inference geography set in each `model` object, or none of them may have a pin.